Teaching AI Fluency, available on Claude Academy, builds on feedback and questions that arose from an earlier course, AI Fluency: Framework & Foundations. It is designed for educators, and it answers one question in particular: how can an educator apply the AI Fluency Framework to their personal teaching practice?